A request for enterprise-scale Claude Code quotas drew a response from Anthropic within a week, in the form of a beta program. The team that raised the need was at Syracuse University, according to Anthropic's case study. Evidence that Anthropic's values fit the university's also came from Anthropic's readiness to share test results that were unflattering and from its open publication of a standard, MCP, both cited by Andrew Joncas, Syracuse's Assistant Vice President of Enterprise Data and AI.